A single sign-on token limits how long a client's event stream lasts in self-hosted Claude Managed Agents. Releases after 0.17.0 began closing the stream 1 minute after that token expires. The agent's turn keeps going on the server, and the client receives no error about the closure. To recover, the client obtains a fresh token, reconnects with it, and lists past events so that anything emitted during the gap is filled in.